Arguments that arrive with a tool call in a non-beta Claude API response can be read in Java as a loose map or as your own type. Both forms start from the underscore accessor, because `ToolUseBlock` and `ServerToolUseBlock` in the Anthropic Java SDK come without an `.input()` method.

```java
toolUse._input().convert(Map.class);      // generic map
toolUse._input().convert(MyInput.class);  // typed object
```

For the second line to work, declare `MyInput` as a Java record, or annotate the fields of an ordinary class with `@JsonProperty`.